**I've always put API keys in environment variables. Same deal for a Claude Code cloud scheduled task?**

Not in an Anthropic-hosted environment. The environment variables of a Claude Code cloud environment can be seen by anyone who uses that environment. For the APIs that Claude calls during a run, store the keys as network secrets, and keep environment variables for other values the run needs. One caveat: some requests never get a network secret, so check that list against the calls your task makes before you depend on one. Cloud scheduled tasks, formerly routines, are in research preview, so this behavior may change.